**I remember Claude Code saying to retry a web fetch after about a minute when the domain check was throttled. Is that still the advice?**

That wording is from before v2.1.286. The WebFetch tool's message then read `The safety check for domain example.com is temporarily rate-limited (too many domain checks from this network). Retry after about a minute; retrying sooner will fail the same way.` From v2.1.286, the message says the limit is shared and can stay exhausted for minutes, and it tells Claude to continue without the page and try again at most once later. Versions before v2.1.285 had no separate message for this case: a rate-limited domain safety check was reported with the `Unable to verify` message.